A policy analyst drafts long research reports alongside Claude in her organization's writing app. Often she needs only one paragraph reworked, and the app's developers want changes confined to that passage.

Anthropic introduced the text_editor tool for this kind of work on March 13, 2025, alongside its token-saving API updates for Claude 3.7 Sonnet. The tool is designed for applications where users collaborate with Claude on documents. With it, Claude can make targeted edits to specific portions of text within source code, documents or research reports. Anthropic said this reduces token consumption and latency while increasing accuracy. For the analyst's app, adding text_editor means an edit can address the one paragraph she asked about, and the same approach applies to a section of a source code file.